Managing load across various Claude deployments is easier, according to Anthropic, when rate limits can be tuned for each environment independently of the others. The overall organization rate limits remain the boundary, and any per-environment setting has to fit within them. In the Anthropic API Console, this independent adjustment is made per workspace, through the Workspaces feature announced on September 10, 2024.